The conference is over, and an event planner named Owen wants the daily agenda tile on his iPhone gone for good, along with the recurring job that refreshed it.

Owen needs to delete the custom widget, which he made with Claude for iOS (widgets are in beta on the Pro, Max, and Ultra plans):

1. Open the widget in Artifacts.
2. Tap the three-dot menu "···."
3. Tap "Delete."

He should read the alert before going on. If it names a scheduled task, that task and its past runs are deleted as well, and chats from those runs can be deleted too. If he deletes the artifact somewhere else instead, he also has to delete its task under Scheduled. Deleting a widget doesn't stop a task in a project or one he made himself.